**Where `{"type": "restrict"}` comes from in Claude Tag**

The object `{"type": "restrict"}` is what governs Claude around Slack guests when no level has made a choice. A workspace that stores its own policy passes it to channels that store none, because the nearest level with a value is the one that counts. An organization owner sees the option in claude.ai under **How should Claude work in channels with guests**. Developers using the Claude Tag API (beta, Claude Enterprise only) set it by sending a guest policy object as `guest_policy`.